Applying for Enterprise Frontier Safeguards (EFS, in beta) calls for one of three roles, set by platform:

| Platform | Role |
| --- | --- |
| Claude Platform | Organization Admin in the organization that applies |
| Claude Platform on AWS | Admin in the Claude Console, selected when signing in from the AWS Console |
| Claude Models on Google Cloud (Anthropic managed) | `roles/claude.admin` on the Google Cloud project whose Claude organization applies |

The Google Cloud role lets its holder open the Console from Google Cloud.